**Why a cache write costs more and a cache read costs less**

With Claude API prompt caching, putting tokens into the cache carries a premium of roughly 1.25x, and the response reports them as `cache_creation_input_tokens`. Getting tokens back out of the cache is cheaper than sending them uncached, at a rate that varies from model to model, and that count is `cache_read_input_tokens`. Uncached tokens, which caching did not touch, are charged at full cost under `input_tokens`.